**Load check versus shop schedule in Claude for Manufacturing**

The quote-build skill in Anthropic's Claude for Manufacturing plugin distinguishes two activities that can look alike. Its reference file `date-and-load.md` puts one in scope and excludes the other.

| | Load check | Finite-capacity scheduling |
|---|---|---|
| In scope for the skill? | Yes | No |
| Output | The work the job adds, what is already committed on those work centres, and where it does not fit, with reasoning shown | A re-optimised shop calendar |

The load check is narrow. Claude reads the planning or schedule export and answers one question, namely whether the job can be delivered by the requested date given what is already committed. The work centres it examines are supplied by the plant's own data: they come from the routing or, when an operation was derived from geometry, from the Plant context's machine class to work centre map. When the answer is yes, Claude confirms the date and states what it depends on, which is usually the arrival of material and the current load holding.

The file gives its own reason for excluding optimisation. It says that producing an optimal shop schedule is a constraint-optimisation problem, and that a language model asked to do it "will return a plausible-looking answer that quietly violates constraints". In the file's view such an answer is worse than returning nothing, because it looks authoritative. The same line is drawn elsewhere in the plugin, where the `daily-production-report` skill applies it to reschedule proposals.